A hobbyist indexing his board-game rulebooks has Claude set up in LlamaIndex for answering, and now he needs something that turns text chunks into vectors so that similar passages can be found. He asks which piece should handle that job.

The Claude Cookbook recipe "Multi-document agents" (published March 2, 2024) splits the work between two models. Claude Opus 5.5 is the LLM, and the embeddings come from a Hugging Face model, `BAAI/bge-base-en-v1.5`. In Python:

```python
from llama_index.embeddings.huggingface import HuggingFaceEmbedding
from llama_index.llms.anthropic import Anthropic

llm = Anthropic(model="claude-opus-5-5")
embed_model = HuggingFaceEmbedding(model_name="BAAI/bge-base-en-v1.5")
```

Note the argument names: `model_name` for `HuggingFaceEmbedding` and `model` for `Anthropic`. The recipe installs `llama-index-embeddings-huggingface` beforehand and afterwards assigns `embed_model` to `Settings.embed_model`.